At a restaurant franchisor, regional managers have been told to mark their Claude conversations with a region code so that a new spending dashboard can sort them. They report back that they can't attach the code to a conversation outside a claude.ai project, and the dashboard's developer is asked for a fix.

The fix is an admin setting, and an owner of the Claude Enterprise organization makes it. On the claude.ai tags page, https://claude.ai/admin-settings/tags, a tag has a **Chats and sessions** setting. Once an owner sets it to **Optional** or **Required**, members can add that tag to a chat, or to a Claude Code or Cowork session, that isn't in a project.

The dashboard can then count that work through a Usage and Cost Analytics API report with chat and session tags, a beta feature for eligible Claude Enterprise organizations.